# Contracts, Fixed Assets and Banking in DualEntry's Claude Plugin: A Comparison

The DualEntry plugin, found on the Claude marketplace, brings a user's DualEntry accounting data into a Claude conversation, where it can be searched, created and managed. Three of its working areas are compared here by purpose and by tool set.

| Area | What the listing says it does | Tools |
|---|---|---|
| Contracts | Drafts revenue recognition contracts with automated billing and recognition schedules | `create_contract`, `get_contract_detail`, `preview_contract_schedule` |
| Fixed assets | Capitalizes fixed assets with full depreciation schedules | `create_fixed_asset`, `preview_fixed_asset_schedule`, `get_fixed_asset_schedule`, `patch_fixed_asset`, `delete_fixed_asset`, plus `get_depreciation_book` and `list_depreciation_books` |
| Banking | Lets users review bank-match suggestions to speed up reconciliation | `list_bank_match_suggestions`, `create_bank_match`, `get_bank_match_status_counts`, `get_bank_transaction`, `list_bank_transactions` |

Some terms help in reading the table. To capitalize a purchase is to book it as an asset, and depreciation allocates its cost over time. Reconciliation is the comparison of bank activity with the books.

The tool names show several patterns. Every area has one tool beginning with `create_`: one for a contract, one for a fixed asset and one for a bank match. Contracts and fixed assets both involve schedules, and each has a matching preview tool, `preview_contract_schedule` and `preview_fixed_asset_schedule`. Fixed assets form the largest of the three groups, with seven tools once the two depreciation-book tools are counted, against five for banking and three for contracts. Only the fixed-asset group includes tools named for patching and deleting.